**Q: We haven't connected anything to Claude yet. I'm guessing the Small Business plugin's inbox-manager skill only gives a cut-down digest until we do?**

That guess is mistaken. When there is no connector, meaning no connected tool, the inbox-manager skill in Anthropic's Small Business plugin produces the same email digest with a different last line. The drafts become the deliverable, and the closing question changes to something like this example:

```
Here are the 11 drafts, ready to copy into your mail client. Want them as
one file or one at a time?
```

The skill calls this "a complete outcome, not a degraded one." Its reason is that the owner still skipped the hour of triage and the hour of writing.